Claude Fable 5.1 may issue fewer parallel tool calls (several tool calls in one response) than earlier models. The difference is most noticeable in long agent loops where the next reads are only implied. Examples are custom coding agents, bash and text editor harnesses, and computer use. Standard function calling is unaffected. To address it, add an instruction that tells the model to batch independent tool calls.